With VS Code or a JetBrains IDE connected, Claude Code sends each `Edit` or `Write` diff that needs your approval to the editor's diff viewer by default. To review those diffs in the terminal instead, add this to `~/.claude.json`, not `settings.json`:

```json
{
  "diffTool": "terminal"
}
```

The key is `diffTool`, and `"auto"` is the value that gives the editor behavior. Its `/config` entry, **Diff tool**, is visible only during a connection to one of those IDEs.